`LoadConfig()` is a sample C++ function in the Zoom plugin's Meeting SDK Windows reference that reads config.json with jsoncpp. It streams a `std::ifstream` into a `Json::Value`, extracts fields with `.asString()`, turns the JWT into a `std::wstring` for the SDK, and converts the meeting number with `std::stoull`. A missing file or a parse exception produces a message on `std::cerr`.

```cpp
#include <fstream>
#include <json/json.h>

void LoadConfig() {
    std::ifstream f("config.json");
    Json::Value config;
    if (f.is_open()) {
        try {
            f >> config;
            std::string jwt = config["sdk_jwt"].asString();
            std::string meetingNum = config["meeting_number"].asString();
            std::string passcode = config["passcode"].asString();
            sdk_jwt = std::wstring(jwt.begin(), jwt.end());
            meeting_number = std::stoull(meetingNum);
            // ...
        } catch (const std::exception& e) {
            std::cerr << "Error parsing config.json: " << e.what() << std::endl;
        }
    } else {
        std::cerr << "config.json not found" << std::endl;
    }
}
```